**This one's flaky and driving me mad. I wait for the idle event, delete the session, and every so often I get a 400 saying it's still running. But the stream just told me it was idle!**

You're hitting a timing race in Claude Managed Agents. The SSE (server-sent events) stream emits `session.status_idle` a little before the session's queryable status is updated to match. If your client breaks on idle and calls `sessions.delete()` or `sessions.archive()` straight away, the call sometimes lands in that gap and returns a 400 with "cannot delete/archive while running." That's why it fails only intermittently. Before either call, poll `sessions.retrieve()` until the returned `status` is no longer `running`.